At a furniture manufacturer, the chief operating officer has given staff access to AI, yet few ideas have become working systems. A board member asks him what is missing.

Anthropic's explanation for creating Claude Frontier Academy, its training program for nominated people, addresses this gap. Anthropic says that "talent is one of the most pressing issues in AI implementation." In its view, a small team of high-agency people with the right skills and access to Claude can transform an entire company. The hard part, according to Anthropic, is building that depth of talent: engineers with the highest level of AI fluency who can take Claude from an idea to a system in production and turn it into faster processes and new products and services. On this argument, access to Claude is one ingredient and skilled people are the other, and the Academy is meant to train those people.